**Q: Cost of equity in dcf-model: method and inputs?**

A: CAPM, the capital asset pricing model. The dcf-model skill in the model-builder plugin of Anthropic's financial-services repository uses this formula when researching the cost of capital for a discounted cash flow valuation:

```
Cost of Equity = Risk-Free Rate + Beta × Equity Risk Premium
```

Each input has a specified basis. The risk-free rate is the current 10-year Treasury yield. Beta is the stock's 5-year monthly beta measured against a market index. The equity risk premium is 5.0-6.0%, a range that the skill labels the market standard. The resulting cost of equity then feeds the weighted average cost of capital (WACC).